To show that a class of break once missed by CI is now caught, a row is added to the mutation table of `tools/tfcompat`, found in `tfcompattest/toy_test.go`. Reviewers of the Anthropic Terraform provider ask for that row, along with the new check in `tools/tfcompat`, when the `breaking-changes` job failed to catch a break they found. Either the same pull request or a follow-up may carry the work, according to REVIEW.md in anthropics/terraform-provider-anthropic.